An admin or owner of an end customer's Anthropic organization has about an hour from creation to open an enrollment link and log in. If the link for their Claude Platform user profile runs out first, Anthropic's Verification Portal directs them to request a new link from your platform. The text they see on screen is **This invitation has expired**.